Suppose a response from the Claude API contains an output value that was not there before, or an error type starts appearing under different conditions, even though the application never changed its API version. Both are permitted. Anthropic can also introduce new optional inputs and new variants of enum-like output values (streaming event types are one example) without issuing a new version. What stays fixed for a given value of the `anthropic-version` header is the set of existing input and output parameters.